Yuki's end-of-day script shuts down her MCP test setup, and she has been adding lines that delete leftover socket and token files by hand. She also wonders what happens to a request that is still running at that moment.

With the MCP Inspector's mcpdo tool (v2), one command covers the cleanup:

```bash
mcpdo daemon stop
```

On a clean stop, the background daemon `mcpdod` refuses new work and gives in-flight requests a short grace period. It closes every connection it holds, and it removes its socket, its token file (`mcpdod.token`) and its lock (`mcpdod.lock`) from the daemon directory.

Yuki can delete her manual removal lines. The grace period is short, so she should let long requests finish before stopping. This tidy sequence describes a clean stop only; a crash leaves a stale socket and lock for the next daemon to clear.